**Troubleshooting: Claude Platform EFS instructions don't match Amazon Bedrock**

These entries are for platforms that offer Enterprise Frontier Safeguards (EFS) to end customers through Amazon Bedrock. EFS keeps retained prompts and responses in storage that the customer controls. The mismatches below share one cause: the general EFS pages linked from the Bedrock platform guide describe Claude Platform, and several parts work differently on Bedrock.

**A page refers to a workspace with EFS on.** Substitute the end customer's Bedrock project. Each end customer who uses EFS has their own project in your AWS account.

**The storage steps don't fit your environment.** On Amazon Bedrock you configure storage through AWS. The bucket and key are saved on each project with the AWS CLI command `aws bedrock put-project-data-retention-storage`, not on the account.

**You are looking for a way to fetch Safety Cases.** A Safety Case is raised when automated review finds possible misuse. Bedrock platforms receive them as files and in no other way, so look in the bucket under `review-cases/`. Each Case file lists the flagged transcripts.

**Nobody noticed a new Safety Case.** S3 event notifications are the alerting method on Amazon Bedrock, so use them to learn when a Case file arrives. Timing matters here, because whoever holds the bucket should save a response as `review-responses/CASE_ID.json` within 7 calendar days of the Case's arrival.